**The intake form and the order of checks in RFQ to quote**

The claude-for-manufacturing plugin, kept in the anthropics/claude-plugins-official repository, passes work between skills through written contracts. The intake form contract, at contract version 7, describes the form that `customer-inquiry-intake` emits and `quote-build` consumes in Chain 1, which runs from a customer's RFQ (request for a quote) to a finished quote. To show the shape in use, the contract includes a YAML form for an invented aerospace customer, with a single line item that can be quoted even though it violates a real plant constraint.

That violation is recorded in `constraint_violations`, whose entries have four fields:

```yaml
constraint_violations:
  - constraint: "true position on 3-axis milling"
    requested: "0.0005 in"
    plant_capability: "0.002 in demonstrated"
    source: "## Plant context, site Fairview capability"
```

The example also carries two registers. A `missing_register` row holds `line_no`, `field`, `why_it_matters` and `should_have_come_from`. An `ambiguous_register` row holds `line_no`, `field`, `values_found` and `why_it_matters`, and every value in `values_found` has its own `source_ref`.

Sequence explains why the violation sits on the form at all. The manufacturability check is placed ahead of the bid recommendation on purpose, so a job the plant cannot build as specified surfaces during intake and not after someone has already priced it. The contract keeps that ordering visible by carrying `constraint_violations` next to the recommendation those violations informed.

In the example the violation does not stop the job: `recommendation` is `bid` and `hard_disqualifier_stopped` is `false`. When that flag is `true`, the plant cannot build the job as specified. `quote-build` then produces a quote only on an explicit override, and it carries the disqualifying constraint onto the quote's exclusions list.